**How do I make a single-question agent more accurate?**

*No voters, no second opinions. What's left for accuracy in a Claude Managed Agents Q&A agent?*

Three levers apply to a Claude Managed Agents (beta) agent that answers one question at a time:

1. Supply the documents and tools it needs.
2. Instruct it in its `system` prompt to check its own work before replying.
3. Raise its effort above the model's default by setting the model as an object, in the form `model: {"id": ..., "effort": ...}`.

On Claude Fable 5.2 and Claude Mythos 5.2, set effort above `high` only where you have measured a gain. These steps take the place of extra solver or checker passes, each of which multiplies the cost of every answer.